A customer's organization can lose its connection to a live Linked billing app on Claude Platform (beta) while Anthropic is reviewing a change to that app. This can happen when the person who approved the connection is a test user, because all connections that person approved end together. The action that triggers it is removal of the person from the app's **Test users** list.